Kwame asked for fixes to four vulnerabilities in his university lab's data-upload tool. Three came back as patches. For the fourth he received only a brief explanation, and he wants to know why.

The Claude Security plugin for Claude Code writes a patch only when its independent review, done by agents other than the one that wrote the fix, can vouch for three things:

1. The change addresses that one finding.
2. It introduces no new vulnerability.
3. It leaves the code's behaviour otherwise unchanged.

A change to which inputs the code accepts counts as a behaviour change. A fix that alters what Kwame's tool accepts can therefore fail the third condition. When the review cannot vouch for all three, the user gets a short note explaining why instead of a patch, which is what Kwame has for his fourth finding.